**Override files and project names in a Compose rollback**

*I inherited a self-hosted Claude Managed Agents stack with a `docker-compose.override.yml`, one more extra Compose file and its own project name. How do I tell Compose about those before rolling back?*

Use two environment variables in the terminal that runs your Compose commands.

`COMPOSE_FILE` lists every file when the stack uses extra Compose files. Naming only the extras isn't enough: include `docker-compose.yml` and any `docker-compose.override.yml` too. For a stack with an egress file and no override, it looks like this:

```bash
export COMPOSE_FILE=docker-compose.yml:docker-compose.egress.yml
```

Your list would also contain the override file.

`COMPOSE_PROJECT_NAME` holds the custom project name, so export yours under that variable. Set both before stopping the new stack and starting the old one.